# Questions and answers: starting project instructions in Claude Code

**Our repository already has an `AGENTS.md`. Can Claude Code use it?**
Yes. Claude Code is able to read a repository's `AGENTS.md` files in place of CLAUDE.md, its markdown file of persistent instructions, so an existing `AGENTS.md` can serve as the project instructions.

**We have no instruction file. What is the quickest start?**
The `/init` command. Claude examines the codebase and writes a starting CLAUDE.md that lists the build commands, test instructions and project conventions it finds. You then add what Claude wouldn't discover by itself.

**Will `/init` replace a CLAUDE.md that we wrote by hand?**
No. Where the file already exists, `/init` proposes improvements instead of overwriting it.

**Can we see what will be written before any file is created?**
Set the environment variable `CLAUDE_CODE_NEW_INIT` to `1` before running `/init`. That switches the command to an interactive, multi-phase flow, which ends with a reviewable proposal and writes no files before presenting it.

**What else does the interactive flow do?**
It begins by asking which artifacts you want: CLAUDE.md files, skills and hooks. A subagent then explores the codebase, and follow-up questions fill in whatever is still missing.

**Where is the variable set?**
Either in the `env` block of a settings file or in the shell:

```bash
export CLAUDE_CODE_NEW_INIT=1
```

**Should it be unset afterward?**
There is no need. `CLAUDE_CODE_NEW_INIT` affects nothing except how `/init` runs, so it can stay set.